**Q: How does a Claude Code cloud session get at my GitHub code? Do I have a choice in how I hook it up?**

A Claude Code cloud session runs on cloud infrastructure, so it needs access to your GitHub repositories to clone code and push branches. You can grant that access in two ways. One is to authorize the Claude GitHub App during web onboarding. The other is to run this command in your terminal, which sends your local `gh` CLI token to your Claude account:

```text
/web-setup
```

Organizations with Zero Data Retention enabled or the HIPAA configuration applied can't use `/web-setup`. On Team and Enterprise plans the command is hidden until an Owner turns on Quick setup.